**Q: I only have a ticker symbol, no filings yet. Can I start anything in Anthropic's initiating-coverage skill, and what would I get back?**

A: A ticker is enough for Task 1, Company Research. In the initiating-coverage skill from anthropics/financial-services, which builds equity research initiation reports in five tasks, Task 1 needs only a company name or ticker. It researches the company's business, its management and its industry. The deliverable is a research document of 6-8K words (6,000 to 8,000), supplied as a markdown (.md) file. The skill's deliverables policy lists that document as the only output of Task 1, so Claude is told to create nothing else alongside it.